**Sign-in is failing for one new MCP server on our Claude Enterprise tunnel, while the older ones work. We publish split metadata. Where would you look?**

Start with the new server's `/.well-known/oauth-protected-resource` document. When the OAuth authorization server has a route on the tunnel and you publish split metadata, the `authorization_servers` field in that document has to list the hostname of the authorization server's route. Sign-in can fail when it doesn't.

The check is per MCP server, so working older servers say nothing about the new one. If the hostname is missing, edit the document to include it. This check belongs before the Owner adds the custom connector in claude.ai. It applies when the authorization server is inside your network or its source-IP allowlist blocks Anthropic.